A warehouse planning agent has a developer-written tool for looking up stock levels, plus the Claude API's code execution tool for forecasts. One response contains calls to both. The developer's parser finds the code execution call, finds no output for it, and logs a failure.

Nothing has failed. A client tool is one that the developer's application runs itself, while code execution runs in Anthropic's sandboxed container. When Claude calls a client tool alongside code execution, the API returns the code execution call without its result.

The application should run the stock lookup and send back the `tool_result` blocks for its client tools. The code execution result then arrives in a later response. The parser therefore needs to tolerate a code execution call whose result is still outstanding, and look for that result after the client results have been sent.